**Recognizing Claude Enterprise plugin IDs by prefix**

The prefix of an ID from the Claude Enterprise Plugins API tells you what it identifies. A value starting with `pluginver_` names a plugin version, and the plugin object holds two of them: the newest version sits in `latest_version_id`, while the one delivered to members sits in `served_version_id`. Values starting with `marketplace_` belong in `marketplace_id`, and `plugin_` marks the plugin's own `id`. To learn whether a plugin has been pinned, which keeps your own uploads from replacing the served version, read the boolean that starts as `false` and stays `true` after pinning: `served_version_pinned`.